**Questions and Answers: Chart Conventions in Task 4 of Initiating-Coverage**

These answers describe the example code for Chart Generation (Task 4) in the initiating-coverage skill, which belongs to the equity-research plugin in Anthropic's `anthropics/financial-services` GitHub repository.

**What text formatting do the revenue charts and the DCF (discounted cash flow) heatmap share?**
All three set axis labels in bold 12-point. Titles follow the pattern "Figure N - ..." in bold 14-point with `pad=20`. A 9-point italic gray attribution is placed with `fig.text(0.12, 0.02, ...)`.

**Is the attribution identical everywhere?**
No. The revenue charts read "Source: Company data, [Firm] estimates", and the heatmap reads "Source: [Firm] estimates".

**Which styling is common to the two revenue charts?**
They use the colors #1f77b4, #ff7f0e, #2ca02c and #d62728, and they share these lines for the legend, grid and plot borders:

```python
ax.legend(loc='upper left', frameon=False, fontsize=10)
ax.grid(axis='y', alpha=0.3, linestyle='--')
ax.set_axisbelow(True)
ax.spines['top'].set_visible(False)
ax.spines['right'].set_visible(False)
```

**How is a finished chart written to disk?**
The functions for charts 03, 04 and 28 each call `plt.tight_layout()`, then `plt.savefig` with a PNG filename and `dpi=300, bbox_inches='tight', facecolor='white'`. They next call `plt.close()` and print the filename after "✓ Created:".

**What inputs does the valuation football field need?**
That chart shows a price range for each valuation method, and its data comes from the Task 3 valuation. The example keeps a `valuation_methods` list of DCF Analysis, Trading Comps (NTM) and Precedent Transactions. The lists `valuation_low` and `valuation_high` line up with it position by position, and `current_price` and `target_price` hold single values.

**Are the example's prices real?**
They are sample data, including the current price of 50 and the target of 55.